# Design note: three tasks, three levels of specificity in Agent Skills

Our team is writing Agent Skills, which are `SKILL.md` instruction files for Claude, for migrations, reports, and code review. We match how specific each one is to the fragility and variability of its task.

**Migrations get low freedom.** They are fragile, error-prone, and must run in exact sequence, which is the narrow bridge with cliffs on either side. We give a specific script:

````markdown
Run exactly this script:

```bash
python scripts/migrate.py --verify --backup
```

Do not modify the command or add additional flags.
````

**Reports get medium freedom.** We have a preferred pattern, tolerate some variation, and let configuration affect behavior, so a parameterized Python template fits:

````markdown
Use this template and customize as needed:

```python
def generate_report(data, format="markdown", include_charts=True):
    # Process data
    # Generate output in specified format
    # Optionally include visualizations
```
````

**Code review gets high freedom.** Several approaches are valid, context drives decisions, and heuristics guide the work. This is the open field, so text instructions suffice:

```markdown
1. Analyze the code structure and organization
2. Check for potential bugs or edge cases
3. Suggest improvements for readability and maintainability
4. Verify adherence to project conventions
```

**Testing plan.** We intend to use all three Skills on Claude Haiku, Claude Sonnet, and Claude Opus, and a Skill's effectiveness depends on the model it is added to, so each gets tested on all three. On the fast, economical Haiku we check for sufficient guidance. On the balanced Sonnet we check clarity and efficiency. On Opus, with its powerful reasoning, we check that nothing is over-explained.